**How to place problems and vocabulary on a tiered math worksheet**

These steps follow the instructions that Anthropic's `k12-lesson-differentiation` skill gives Claude for math worksheets in its Below, At and Above tiers. Content common to the documents sits under `shared` in `differentiation.json`, and a `from_shared` block pulls an item from there onto a page.

1. **Store each problem once.** The core problem set used by all tiers goes in `shared.t1` through `tN`, one task per key. Every task has two facets: a teacher facet, which is a plain sentence on the difficulty and what to watch for, and a student facet, which is the problem itself.

2. **Bring in the glossary.** Use a `from_shared: vocabulary` block in the Vocabulary section. The renderer lays out the term–meaning pairs on its own, so a pipe-character table must never be typed into a `text` field.

3. **Decide on a scaffold.** On the Below tier only, problem N may get one scaffold block and no more. It sits directly above the problem, is headed "For Problem N — ...", and follows the fade of rules R4 and R7, two of the skill's eight math differentiation rules.

4. **Pull the problem.** Problems are added one at a time with this block, and a workspace block goes after it:

```json
{"type": "from_shared", "key": "tN", "label": "N"}
```

Pulling by key means the wording is never re-typed and reads the same on all three tiers.

5. **Leave out answer boxes.** Work space after each problem is automatic, and the skill says not to add answer boxes for problems.